Picture an agent that installs a library, calls tools on its MCP servers and talks to a single API at `api.example.com`, with everything else kept closed. On Claude Managed Agents, each of those three needs maps to one field. One side effect to expect is that `web_search` and `web_fetch` can reach the listed API host too, while the two flags add no hosts for those tools. The environment's deny-by-default `limited` configuration for this job is:

```json
{"networking": {"type": "limited", "allow_package_managers": true, "allow_mcp_servers": true, "allowed_hosts": ["api.example.com"]}}
```